**I'd assumed context editing works as usual on message threads, since the server holds the conversation anyway. True?**

Mostly not. With message threads, a beta feature of the Claude API, a request that includes `thread` accepts one context editing setup: `clear_thinking_20251015` with `keep: "all"`. You get a 400 error in each of these cases:

- The request uses `clear_tool_uses_20250919`.
- It uses `clear_thinking_20251015` with any other `keep` value.
- It uses `clear_thinking_20251015` and omits `keep`.

In a `thread_unsupported_request` error, the value `context_management` in `error.details.unsupported` tells you that the request uses context management or compaction that threads don't support. If your agent depends on clearing tool uses, send the full conversation without `thread`.